Transcribing spoken conversations is a job shared by two companies in "Powered by Claude", Anthropic's curated list of businesses that use Claude. Speech-to-text conversion with generated summaries of meetings and conversations is the service of Otter.ai, filed under Communications. Call transcription combined with automatic detection of meetings and tasks, plus help with writing and research, describes Highlight AI, a context-aware desktop assistant filed under both Communications and Data and analytics.